Naomi defends a sporting-events company against an injury claim. Reading through the file, she wants the events that take the plaintiff's case apart to stand out from everything else.

Under the defense framing of the chronology skill in the litigation-legal plugin (Anthropic's anthropics/claude-for-legal repository), significance tags are applied from the side disproving the claim. The 🔴 tag goes to events that break elements of the claim, such as a failure of causation, notice or reliance. It also goes to events that open statute-of-limitations or jurisdictional defenses, and to events that support affirmative defenses: release, waiver, assumption of risk or comparative fault.

Events that undermine the plaintiff's narrative get 🟡, and background gets ⚪. In Naomi's timeline, an event supporting a release or waiver defense would be 🔴, and one that only weakens the plaintiff's story would be 🟡.